`disableSideloadFlags`, set to `true` in the Claude Code managed settings on an SSH host, makes Claude Desktop remote sessions on that host load no plugin from the user's device. Hooks that are set up on the host keep running. Sessions report the block with `Managed settings on <host> block desktop skills and plugins.` In versions before Claude Desktop 19.9903.0, the message starts with `Desktop skills and plugins are off in this session.`